**MCP servers missing from Code sessions on older Claude Desktop versions**

On a device running a Claude Desktop version from before v2.110.0 (2026-09-15), user-added MCP (Model Context Protocol) servers and those declared in a project's `.mcp.json` can drop out of Code sessions, and they stay out until the app updates. One cause is a managed server list that the older version fails to read at all. This happens when all entries are of the kind that only sets tool policy for plugin-provided servers, so such a list should wait until the whole fleet is current. The list is `managedMcpServers`, and the entries in question have `transport` set to `policy-only`.